Just-in-Time (JIT) provisioning adds users to a Claude Team, Enterprise or Console organization automatically the first time they log in. It becomes a choice once single sign-on is enabled. Users who are assigned to the Anthropic app in the company's Identity Provider (IdP) receive the User role by default at that first login. JIT is the simplest automated option: selecting "Just-in-Time (JIT)" as the provisioning mode in the User provisioning section of Organization and access is all the configuration it needs.